`budget_reached` is the stop reason a Claude Managed Agents session (beta `managed-agents-2026-04-01`) reports when its tracked list cost hits `max_list_cost`, the session's spend cap. The pause lifts once `sessions.update` raises `max_list_cost` above what the session has already consumed. The session then resumes the interrupted turn on its own, from the state it stopped in and with its context intact. In Python, a session that paused at $0.12 can be released like this (amount in cents):

```python
client.beta.sessions.update(
    session.id,
    budget={"type": "limit", "max_list_cost": {"currency": "USD", "amount": "500"}},
    betas=["managed-agents-2026-04-01"],
)
```